`user.message` must already be sent when the TypeScript reference custom tool loop for Claude Managed Agents (beta) starts. The loop, which answers a session's tool calls, begins by reading the event history, and it finishes immediately if the last turn there is over. Its other precondition concerns the SDK: `@anthropic-ai/sdk` has to be version 1.19.0 or later, because that was the first release with permission policies on custom tools.